SEP-985, a 2025-07-16 Model Context Protocol (MCP) proposal, diagrammed how a client moves from the resource server to the authorization server. The MCP server, acting as resource server, returns protected resource metadata that contains the authorization server URL. The client validates this metadata, builds the authorization server metadata URL, and sends the authorization server this request:

```
GET /.well-known/oauth-authorization-server
```

The reply is the authorization server metadata. SEP-985 is Final and historical, and the current MCP specification is authoritative.